XML prefilling in Anthropic's sales-report example takes two steps. The user turn supplies the complete `<report>` template, and the developer then prefills (writes the start of) the `Assistant` turn with the template's first lines, stopping at an unfinished attribute:

```xml
<report>
    <summary>
        <metric name=
```

Claude's output continued from that exact point:

```xml
"total_revenue">$842,567.00</metric>
```

It ran on through `</report>` and did not repeat the opening lines. The pattern is limited to Claude models that support prefilling, so Claude 4.6 and later models and Claude Mythos Preview are excluded.